**Questions educators ask about "Designing assignments for AI Fluency"**

*What is this lesson, and who is it for?*
It is a lesson in Claude Academy's Teaching AI Fluency course, aimed at educators. It covers how to design assignments that help students build AI Fluency and also show that they have it.

*Which principles should guide the design?*
The lesson emphasizes three. They are authenticity (the assignment mirrors real-world AI collaboration), iteration (students get chances to refine their work), and pedagogical transparency (students know the collaboration process is assessed along with the outputs).

*Can an assignment centered on a finished product still tell me anything about how a student works with AI?*
Yes. The course calls these outcome-based assignments, and although they focus on products, they reveal collaboration skills. One example is asking students to improve AI outputs. Another is having them compare different AI systems.

*Will these assignments leave me with more to review?*
The lesson acknowledges that AI-enhanced assignments generate an increased volume of content, and it addresses the problem with practical strategies:

- detailed rubrics
- an emphasis on peer review
- lightning round conferences
- selective sampling of student work

*How might these ideas fit together in one assignment?*
Suppose students are asked to compare different AI systems on a problem from their field, which is an outcome-based task. The educator could put the comparisons through peer review, let students refine them, assess the results against a detailed rubric, and sample the submitted material selectively.